**`{ deny: reason }` after `await next(e)`**

Returned after `await next(e)` in a Claude Code mod's `tool.call` hook, `{ deny: reason }` withholds the result from Claude, which reads the reason in its place. If the tool ran, the deny undoes nothing the tool did; it only keeps the result from Claude. When the tool ran and succeeded, the reason comes after a note such as `Bash ran, and a plugin withheld its result:`.

```javascript
on('tool.call', { tool: 'Bash' }, async ($, e, next) => {
  await next(e)
  return { deny: 'The output was withheld. Continue without it.' }
})
```